**We're deploying the shopping agent from anthropics/commerce-agents and have our own display tool for itineraries. How do plans get shown, and will ours be used?**

The `planning-goals` skill shows plans with the `present_plan` tool. Each step gets a short label, one line of detail and that step's items, with Claude's pick listed first where there is a choice. The exception is the framing turn, when only the outline is sent because the steps are in doubt, and it carries no items. If your deployment registers a presentation tool built for the plan's shape, the skill tells Claude to use it in place of `present_plan`. The same rules apply to that tool.